Consider two tool calls in a Claude Managed Agents session with async tools (beta), where calls run while the agent carries on. One needs your application to confirm it, and the other needs your application to send back a result. In a self-hosted sandbox, the party that must respond can be your worker. While any of these needs is unmet, the call is said to "wait on you".